A finance team asking Claude about its figures wants the replies, and any edits, to match the definitions, models and numbers it already relies on. Cube says its integration achieves this by having Claude operate directly on the customer's governed Cube data, for answers and changes alike. The component that makes the connection is the Cube MCP server, offered through the Cube Software listing in the Claude marketplace.